History-pruning code might treat the message that defined a since-withdrawn tool as dead weight. Deleting it is an edit to the conversation, and so is changing its wording; preserved thinking on the Claude API, which verifies replayed `thinking` blocks against the history before them, gives it no special treatment. Because the definition keeps being sent, any beta header that its dated tool `type` requires must keep being sent too, even once the tool is replaced or withdrawn. These rules govern tool-definition messages, the appended `role: "system"` messages of the `inline-tools-2026-09-15` beta.